**When every department needs the same Claude behavior**

Some work cuts horizontally through a company. Finance charts should match the design team's brand guidelines. Managers in any function draft self-reviews and gather peer feedback. Staff everywhere want answers from the company knowledge base, which can serve as a wiki when Claude is connected to it and paired with skills that know how to search and synthesize it. For a need such as branding, Claude admins can provision a skill, meaning instructions for a task, to all users of Claude in the organization.